**Gray text and colored backgrounds in a Claude Code mod**

When a string in a Claude Code mod's interface should come out gray, the prop to set on the `Text` element is `dimColor`:

```javascript
Text({ dimColor: true, children: ['Plain text'] })
```

When a blue background ends where the words end instead of running across the line, that is the normal behavior of another `Text` prop, `backgroundColor`, whose fill matches the width of the text and goes no further:

```javascript
Text({ backgroundColor: 'blue', children: ['Plain text'] })
```

Both examples are JavaScript.